A token in `stop_details.fallback_credit_token`, which Claude Platform's fallback credit beta attaches to some refusals, depends on what the refused request got done. The request must have read tokens from the cache or generated output that another model can continue. The two grounds aren't worth the same. When partial output is the only basis, the retry can pick up that output, but the token credits nothing.